**Q: I run Claude Cowork in Auto mode, so the safety check still screens a tool I've marked "Always ask," right? I've been clicking through those prompts quickly.**

No, and you should slow down on them. Auto mode ("Automatically approve") normally uses an automated check that reviews actions before they run. For a connector tool set to "Always ask," your answer takes the place of that check. Claude pauses and waits until you either choose "Allow once" or decline, so the decision rests with you. Read each request before allowing it.

"Always ask" is rolling out gradually on Pro, Max, Ultra, Team, and Enterprise plans, subject to organization settings on Team and Enterprise. It works in chat and Cowork but isn't fully supported in Dispatch or research yet.